During Zoom co-browsing, a support agent guiding a customer through a form may be unable to see that a field failed validation. A remedy is to show the error through a visual indicator that masking, which hides content from the agent, does not cover. The Zoom plugin's Form Completion Assistant use case, in anthropics/knowledge-work-plugins, illustrates this by marking the element that contains the field with a class named `has-error`.

```javascript
field.parentElement.classList.add("has-error");
```